**Live transcription and captions with the Zoom Windows Meeting SDK**

Turning speech into text automatically, translating across multiple languages and providing closed captions manually are the three subjects a developer meets when using live transcription in the Zoom Windows Meeting SDK. Manual closed captions are a feature for the host. The document covering them is the Captions & Transcription Guide, which sits in the zoom-meeting-sdk-windows skill of the partner-built Zoom plugin in Anthropic's knowledge-work-plugins GitHub repository.